**Express permission for training on retained data**

Express permission from the customer is the condition for any model training on retained Claude API data. Some features necessarily require storage, and Anthropic retains data so that those features can work. That retained data is never used for model training unless the customer has expressly permitted it. The commitment is one of several that Anthropic applies to Claude API features that need storage.